tiktok-ads-creative-retention is the skill in TikTok Ads Optimizer - Automations.app, a Claude marketplace plugin, that deals with ad creative. It does three things: reviews vertical TikTok ads, interprets video retention, and drafts testable variants of the hook, the proof and the CTA (call to action). It is among the plugin's 11 read-only agent skills.